**Q: Besides the HR databases, can Anthropic's HR Plugin hook into everyday things like our chat, calendar and email? What would it use them for?**

It can, through MCP integrations. The README of Anthropic's HR Plugin lists three communication categories with example tools:

- **Chat** (Slack, Teams): team announcements and candidate coordination
- **Calendar** (Google Calendar, Microsoft 365): interview scheduling and the onboarding calendar
- **Email** (Gmail, Microsoft 365): offer letters and candidate communications

Microsoft 365 appears as an example under both Calendar and Email. These connections are optional, since every command and skill works without integrations, and the plugin's `CONNECTORS.md` file holds the full list of supported integrations.